Harvey's document analysis feature, as its Claude Marketplace listing describes it, accepts uploaded contracts, filings, or case materials and lets users ask questions across thousands of documents at once. The listing says Harvey reads across all of the uploaded files, answers the questions, and shows exactly where in the documents it found support. Harvey is a legal AI platform powered by Claude.